**How the single agent loop kit is packaged**

The single agent loop kit, published by Anthropic in the GitHub repository anthropics/single-agent-loop-kit, is a starter kit for moving a multi-agent system toward one agent loop that loads skills and tools on demand. A multi-agent system here means a router or orchestrator placed in front of specialist subagents. The README labels the kit a reference implementation that is not maintained and does not accept contributions.

The kit's `CLAUDE.md`, the file of instructions for Claude when it works in the repository, lists four kinds of contents: a Claude Code skill kept in `skill/`, four scripts, a reference loop, and a runnable example. For the map of the repository it sends the reader to `README.md`.

Of these parts, the skill is the one meant to travel. Someone who wants to apply the kit to their own agent system puts the skill in their own agent repository and does not work on that system from inside the kit's repository. When a person asks about this, `CLAUDE.md` has Claude point them to "Use it on your own system" in `README.md`.

That arrangement explains one of the rules for changing the kit. The skill gets copied into other repositories on its own, without the rest of the kit around it, so the scripts in `skill/scripts/` stay dependency-free.